**How to make a Bash guard block when it crashes (Claude Agent SDK, Python and TypeScript)**

Use these steps when a `PreToolUse` hook, a callback that runs before a tool call, checks Bash calls and you want a broken check to stop the call.

1. Check your version. The failure option requires Python Agent SDK v0.2.177 or later, or TypeScript Agent SDK v0.3.317 or later.

2. Add the option to the matcher. Here `check_policy` and `checkPolicy` stand for your own policy callback.

```python
options = ClaudeAgentOptions(
    hooks={
        "PreToolUse": [
            HookMatcher(matcher="Bash", hooks=[check_policy], on_failure="block")
        ]
    }
)
```

```typescript
import type { Options } from "@anthropic-ai/claude-agent-sdk";

const options: Options = {
  hooks: {
    PreToolUse: [{ matcher: "Bash", hooks: [checkPolicy], onFailure: "block" }]
  }
};
```

3. Start the query. If the option can't be honored, the query fails at startup without sending your prompt. An error containing `does not honor` means that Claude Code lacks support for the option, so update Claude Code or take the option out. An error containing `did not register your hooks` means that the session was running already and never registered them, and a new session fixes it.

4. Force a failure. Temporarily make the callback raise an error, then ask Claude to run a Bash command. Look for `failed; blocking because onFailure is "block"` in the tool result. The text of your own error isn't shown to Claude.

Before copying this setting to other events, note that `Stop`, `SubagentStop`, `TaskCompleted`, `TeammateIdle`, `PermissionRequest` and `PostToolUse` don't always block with it.